Eric Wendelin is the presenter named for the Code with Claude session "The AI-native engineer: How Netflix moves engineers up the Claude Code maturity ladder." The session was billed as a walk through three subjects: the proficiencies and skills in the maturity model that Netflix uses to scale Claude Code, the infrastructure for measuring those proficiencies and skills, and what Netflix learned along the way.